**Claude answered from the top part of one of my Agent Skill's files and missed a rule further down. That file is only mentioned inside another reference file. Related?**

Quite possibly. When Claude reaches a file by way of another referenced file, it might only preview it, for example with `head -100`, instead of reading the whole thing. Whatever sits past the preview can go unseen, which leaves Claude working with incomplete information.

Change where the link lives. `SKILL.md`, the Skill's main instruction file, should link directly to every reference file, so that nothing is more than one level away from it. Direct links are how you ensure Claude reads complete files when it needs them. Add a link to that file in `SKILL.md` rather than relying on the mention in the intermediate file.